A colleague who was just added to your team tracker can leave comments but may find they cannot yet add or edit entries. That is the starting point for people added to a Claude artifact: commenting comes first. As the owner, you let teammates in your organization add to and change the shared entries by raising their access in Share.